An attached IAM role is the first of two things an AWS workload itself must have for Workload Identity Federation (WIF) with the Claude API. The workload can be an EKS pod, an ECS task, a Lambda function, or an EC2 instance. The second requirement is tooling: either the `aws` CLI or an AWS SDK has to be available in the workload.